**Q: My understanding is that stage 2 of the Claude Security plugin's attack-surface analysis tells me what kind of ordering problem I have and points at a fix, but doesn't change my code. Have I got that right?**

Yes. The Early Reachability Audit classifies every state-ordering gap, where a message is processed earlier than the required ordering permits, by one of three shapes. A missing guard means nothing checks the state before the handler is dispatched. Parse before check means a guard exists but the message body is parsed first. Out-of-order or repeated acceptance means transition messages are accepted in a forbidden order, or again where only once is allowed. Each finding names the smallest change that would fix it, such as adding the state guard or checking state before parsing. No gates or patches are designed or applied in this stage.